**Our MCP server has four scopes, each with its own Keycloak realm role. How many runs does the role removal test take for self-hosted Claude Managed Agents, and will it disturb working agents?**

Four, one per role. In each run, take only that role off the test agent's user (which otherwise holds every scope's role) and have the agent call a tool that needs it. The session's deployment log must have `did not accept`. Put the role back and check that the same call works, using a new session and a vault credential with every scope for each call.

Among the realm's test changes, role removal is the only one that can't stop any agent. The mapper URL, **Custom audience mapping**, and claim name changes all can.